A consultant supports three clients who use Claude in different places: one directly, one on AWS and one on Google Cloud. She is writing a shared tool that fetches each workspace's request caps, and her draft configuration file has three empty slots for a per-platform API version.

One value fills all three. The example requests for List Workspace Rate Limits (`GET /v1/organizations/workspaces/{workspace_id}/rate_limits`, in the Claude API's beta reference) send the same version header at `api.anthropic.com`, on Claude Platform on AWS and on Google Cloud (Anthropic managed):

```bash
-H 'anthropic-version: 2026-10-21'
```

The `anthropic-version` header is an optional string for this endpoint. She stores `2026-10-21` once as a constant and keeps per-platform settings for the parts that differ: the base URL and the authentication. These are a bearer API key at `api.anthropic.com`, SigV4 signing on AWS, and a gcloud access token on Google Cloud.